**Remove this scope**

**Remove this scope** is an option that can appear in the **⋯** menu on a channel's page in Claude Tag's admin settings. Choosing it deletes that Slack channel's sessions, memory, routines, and published artifacts. It doesn't necessarily silence Claude. Where the channel's workspace has its own setting on, or has no setting of its own and the **Slack** page's setting is on, Claude keeps answering with the access it inherits from the workspace. To stop the answers in that case, run this in the channel first:

```
/remove @Claude
```